**Q: I've been brainstorming a logo for my book club in a chat, and I'd love to get it into Goodnotes. I assumed the Goodnotes listing for Claude only handles notes and text, though. Am I out of luck?**

That assumption is mistaken. According to its Claude marketplace listing, Goodnotes creates custom vector graphics and illustrations from SVG code, and logos are one of the uses it names. The others are freeform drawings, icons and artistic designs. Among the three tools in the listing, the one whose name refers to SVG is `draw_svg_image`. Text is just one of the supported outputs, alongside these SVG graphics and diagrams generated from Mermaid syntax.